Swapping the accumulated history of a tool use conversation for a summary is something the Claude API Go SDK's beta tool runner can do on request. The compaction beta has to be enabled first, by adding `anthropic.AnthropicBetaCompact2026_09_04` to `Betas`. After that, the call that performs the replacement on the runner is `CompactBeforeNextTurn(anthropic.BetaCompactionConfigUnionParam{})`.